**Q: Claude Desktop on 3P: which keys control built-in tools and tool search?**

Three managed-configuration keys cover this in Claude Desktop on 3P (third-party deployments), and all of them sit in the Capabilities category. `builtinToolPolicy` appears in the app as "Built-in tool policy", `disabledBuiltinTools` appears as "Disabled built-in tools", and `toolSearchEnabled` appears as "Enable tool search". Each of the three also works with the Admin Console. Like other keys in Claude Desktop on 3P, they can be set in an MDM profile or the local configuration file, or returned from a bootstrap server, unless a label on the key's entry says otherwise.